**Q: We bought 20 seats on self-serve Claude Team, so the invite link stops adding people at 20, right?**

No. On self-serve Team plans, the seat limit for invite link joins is the maximum number of seats the plan allows, not the number you've purchased. Below that maximum, if no seat is available, one is bought automatically and charged to your organization.

The limit differs elsewhere:

- **Sales-assisted plans and plans purchased through AWS Marketplace:** the limit is the number of seats purchased.
- **Self-serve Enterprise plans:** no seat limit exists once the plan is purchased.

When an organization does reach its limit, link joiners aren't added, and an admin can approve their requests once a seat is free.